Audio and video, chat and share, recording and live transcription, phone and subsession: these eight feature areas are what a Flutter app reaches through helpers when it uses the Zoom Video SDK. In the architecture laid out by the partner-built Zoom plugin's video-sdk skill, hosted in Anthropic's knowledge-work-plugins GitHub repository, they make up the layer called domain helpers in the SDK's Flutter wrapper.